**My Claude gift subscription was sent to my old email address, but my Claude account uses a different one. I figured gifts are locked to the address they're sent to. Do I need a second account?**

No second account is needed, because the gift isn't tied to the receiving address. A Claude gift subscription can be redeemed by any Claude account, regardless of which email received the gift. Open the gift email or link from your old inbox, click "Redeem your gift," sign in with the Claude account you normally use, and confirm the redemption. You can also enter the gift code at claude.ai/gift/redeem. In both cases, redeem on the web, since the Claude mobile app can't be used for redemption.